**Decision guide: which Claude Cowork sales feature fits the job**

The Sales plugin for Claude Cowork supports prospecting, outreach, deal strategy, call preparation, pipeline management and personalized messaging. Its skills, including `/pipeline-review` and other forecast-hygiene skills built to score opportunities and call out risk, are meant as starting points. The choices below separate two of those skills from two ways of extending them.

**You need to know how the whole pipeline looks.** Use `/pipeline-review`. It analyzes pipeline health and returns prioritized deals, flagged risks and a weekly action plan.

**You have a sales call coming up.** Use `/call-prep`. It prepares you with account context, research on the attendees and a suggested agenda.

**The skill works but does not reflect your practices.** Customize it in conversation, or save the work you have just done as a skill of your own. A few minutes of discussion is enough for it to run with your standards from then on. One prompt covers both options:

```
Make what we've done in this task so far into a skill, or edit the /pipeline-review skill with my feedback.
```

**You want the review finished before the meeting starts.** Make it a scheduled task. Either type `/schedule` in the prompt or open Scheduled in the Cowork sidebar. For example:

```
/schedule Every Monday at 8am, run /pipeline-review against the current Salesforce pipeline and write the scored sheet and review doc to a new folder under Pipeline named for the week.
```